All outbound web traffic at a regional credit-card rewards company goes through a proxy, and a developer there expected email to take care of itself. Test messages from the self-hosted Claude Managed Agents server never showed up, and the log had a line containing `i/o timeout`.

That text belongs to a group of three with a shared fix: `i/o timeout`, `connection refused`, and `lookup`. For any of them, check the values of `mail.host` and `mail.port`, the settings that name the mail server and its port. Then confirm that the Managed Agents server can reach that host and port directly, because direct access is required. The developer verified both values and asked the network team to open a direct route. He restarted the server afterward. The `check-mail` command shows these mail errors as well.